A help-desk technician, Aisha, gets a ticket saying that an in-house desktop extension has vanished. She needs to learn whether someone removed one bad release or the whole extension.

The Compliance API's activity feed answers that through the `desktop_extension_deleted` activity, which records a deletion made either globally by an admin or, scoped to one organization, by an org owner.

```http
GET /v1/compliance/activities?activity_types[]=desktop_extension_deleted
```

Aisha finds the record whose `extension_id` matches the extension's DXT extension ID and then reads the optional `version` field. A string there names the specific version that was deleted. A null value means that all versions were deleted, so she should not read null as missing information. The record's `actor` field shows who performed the deletion.